A `true` value in `stop_details.fallback_has_prefill_claim` doesn't force a Claude API retry to continue the refused output. Under the fallback credit beta, the unchanged request also redeems the token in that case. The exception is a refusal that came after server or MCP tools ran, where the unchanged request doesn't redeem. Code should also allow for the field being absent: some cloud platforms omit it even though the token has a value.